**List Skill Versions on Google Cloud (Anthropic managed)**

List Skill Versions (beta) on Google Cloud, Anthropic managed, is served from `claude.googleapis.com`. The URL names the project, the `global` location and the workspace, followed by `/invoke` and the usual `/v1/skills/$SKILL_ID/versions` path. The bearer token is an access token printed by `gcloud auth application-default print-access-token`.

```bash
curl https://claude.googleapis.com/v1/projects/$ANTHROPIC_GOOGLE_CLOUD_PROJECT/locations/global/workspaces/$ANTHROPIC_GOOGLE_CLOUD_WORKSPACE_ID/invoke/v1/skills/$SKILL_ID/versions \
    -H 'anthropic-version: 2026-10-21' \
    -H "Authorization: Bearer $(gcloud auth application-default print-access-token)"
```